**When an organization's hook rewrites a tool result in the wrong shape**

Omar administers Claude Code for his company and deployed a script that shortens tool results after each tool call. Following an update, developers report that Claude says it received an error about a rewrite, instead of working with the shortened result.

His script is a managed `PostToolUse` hook: an administrator-managed hook that runs after a tool is used and can rewrite what the tool returned. Claude Code 2.1.334 (December 1, 2026) changed these hooks so that when a tool can't use a hook's rewrite, Claude gets an error that says so.

To keep the rewrite, the hook must return the tool's own output shape. Omar should compare what his script returns with what each affected tool produces, then adjust the script so that the shortened content comes back in that same structure.